**Plain HTTP addresses stop the upgrade**

Inside a manufacturer's private network, a maintenance-scheduling assistant runs on self-hosted Claude Managed Agents 0.17.0. The engineers reached their sign-in service and their secrets service over unencrypted addresses because both sit nearby. In a rehearsal of the upgrade, the new server would not come up.

Release 0.20.0 refuses to start when either of two addresses begins with `http://`. One is `issuer_url`, the address of the identity issuer. The other is the address of the secret manager.

For the issuer, the team follows Anthropic's steps for moving an issuer to HTTPS. For the secret manager, they change the address to begin with `https://`. That rule reaches environment variables too, so a secret manager address supplied through a variable such as `AWS_ENDPOINT_URL` must be changed as well. The engineers search their variables along with their settings files.